Asked for a sample of last quarter's board minutes, a corporate secretary needs a few minutes to find the file and worries the interview will race ahead without it. The corporate-legal plugin's cold-start-interview skill, from Anthropic's claude-for-legal repository, separates quick questions (entity type, exchange, fiscal year end) from those needing typing or an upload (prior issues memo, board minutes, consent precedent, org chart). For the second kind, Claude is told to say "This one needs a typed answer — I'll wait." and not move on until she responds. For uploads she has three options: paste the contents, share a file path, or say "skip for now." If she skips, the gap is flagged in her practice profile, the configuration file the plugin reads, so she can fill it later.